**My wait loop checks `batch.ProcessingStatus` on the object that `New` gave me, and it never changes. What am I missing? (Go, Claude batches)**

The loop has to fetch the batch again on each pass. The value returned at creation is the state at that moment, and `client.Messages.Batches.Get` is how the Go SDK retrieves the current state from the Claude Message Batches API. The batch has finished once `ProcessingStatus` equals `anthropic.MessageBatchProcessingStatusEnded`.

```go
for {
    batch, err = client.Messages.Batches.Get(ctx, batch.ID, anthropic.MessageBatchGetParams{})
    if err != nil {
        log.Fatal(err)
    }
    if batch.ProcessingStatus == anthropic.MessageBatchProcessingStatusEnded {
        break
    }
    fmt.Println("processing:", batch.RequestCounts.Processing)
    time.Sleep(60 * time.Second)
}
```

Printing `batch.RequestCounts.Processing` gives you a progress number on each pass, and the 60-second sleep spaces out the calls. Expect most batches to end within 1 hour, 24 hours at most.